Two tickets landed on Jonas's board at a staffing startup, and each asks him to generate a different kind of link tied to one person's record on Claude Platform. He assumed that a single Python method produced both kinds and could not find it.

The Anthropic Python SDK has two separate beta calls for user profiles. An enrollment URL comes from a method directly on the resource: `client.beta.user_profiles.create_enrollment_url(user_profile_id)` sends POST /v1/user_profiles/{user_profile_id}/enrollment_url and returns a `BetaUserProfileEnrollmentURL`. An action URL comes from a sub-resource: `client.beta.user_profiles.action_urls.create(user_profile_id, **params)` sends POST /v1/user_profiles/{user_profile_id}/action_urls and returns a `BetaUserProfileActionURL`.

```python
# client: Anthropic Python SDK client; params: the request parameters
enrollment = client.beta.user_profiles.create_enrollment_url(user_profile_id)
action = client.beta.user_profiles.action_urls.create(user_profile_id, **params)
```

The signatures differ as well. The enrollment call is listed with `user_profile_id` alone, while the action call takes request parameters after it.